`BetaFallbackParam` names one model for server-side refusal fallbacks, a beta Claude API feature for requests that are refused. In the Claude Java SDK, a list of these objects, one per model, goes to `.fallbacksOfFallbackParams(...)` on the beta `MessageCreateParams.builder()`. This call takes the place of `.fallbacksDefault()` when the developer picks the models. The beta header is still added with `.addBeta(...)`.

```java
.fallbacksOfFallbackParams(List.of(
    BetaFallbackParam.builder().model(Model.CLAUDE_OPUS_4_8).build()))
.addBeta(AnthropicBeta.SERVER_SIDE_FALLBACK_2026_07_01)
```